**`group_member_removal_failed`**

`group_member_removal_failed` is an activity type returned by the Claude Compliance API's `GET /v1/compliance/activities` endpoint. It records that a request to remove members from a group failed. The failure does not mean the group's membership is unchanged: some of the members named in the request may have been removed before the failure happened. To list only these events, filter on the type:

```
GET /v1/compliance/activities?activity_types[]=group_member_removal_failed
```